Dana designs technical proposals as a solution engineer at an industrial equipment maker. A colleague in sales suggested a business data add-on for Claude, and Dana wonders whether it is meant only for people who make cold calls.

The add-on is D&B Hoovers, a connector in the Claude marketplace, and its listing names her line of work. It says the connector is built for prospecting, account planning, sales research, revenue operations and solution engineering. Prospecting is one of five intended uses, so Dana and the revenue operations staff down the hall are part of the stated audience too. The listing also claims that D&B Hoovers helps teams "move from signal to insight to action faster", and it credits this to AI-powered workflows and trusted commercial intelligence.